**Why the issuer isn't `auth.claude.com`**

Users of Sign in with Claude (beta) approve an app at `auth.claude.com` and are redirected back from there, so it is tempting to expect that host as the issuer. The issuer is a different URL: `https://identity.anthropic.com/users`. A back end that compares against the redirecting host would reject valid callbacks. URL-decode the callback's issuer value first, then require an exact match with the `identity.anthropic.com` string. The query parameter that carries it is named `iss`.